**`ensure_indexes` and `preflight` in the MongoDB Atlas example for Claude Managed Agents**

`ensure_indexes(coll, dim=EMBED_DIM)` is a Python helper in the Claude Cookbook's MongoDB Atlas fraud-review notebook for Claude Managed Agents, published June 22, 2026. Given the seeded transactions collection `coll` and the embedding dimension constant `EMBED_DIM`, it creates the vector index and the Atlas Search index if they are absent. It then blocks until both are queryable and reflect the freshly seeded documents, because Atlas Search is eventually consistent. A `preflight` check follows, and the notebook stops unless its `ok` value is true.

```python
ensure_indexes(coll, dim=EMBED_DIM)
check = preflight(coll)
assert check["ok"], "Fix the preflight issues above before continuing."
```